Claude's async tools on `/v1/messages`, which cover the wait tool and tool results with `status: "running"`, add no storage of their own when a request has no message thread. The picture changes on a message thread (`thread`). Threads are not eligible for zero data retention (ZDR), and the thread's own retention then applies to the whole conversation, including tool calls that are still running. Async tools are not HIPAA eligible in either case.